**How do I post a Zoom Team Chat message as the logged-in user?**

Implement the OAuth code flow, then call the messages endpoint with a bearer token:

```
POST /v2/chat/users/me/messages
```

This is the path for a user-type integration, meaning one built on the Team Chat API whose messages appear as the user, as laid out in the Team Chat get-started guide of the Zoom plugin in Anthropic's knowledge-work-plugins GitHub repository. The grant involved is `authorization_code` (User OAuth). The guide refers to `examples/oauth-setup.md` and `examples/send-message.md` for this path. Bot-type integrations on the Chatbot API use a different endpoint, `POST /v2/im/chat/messages`.